"Minor warning, nothing failed" is the message that a bicycle manufacturer's release bot posts to team chat whenever a plugin version's scan result reads `warn`. Is that wording safe?

It is not. In the Plugins API for Claude Enterprise, `content_scan` holds the result of claude.ai's scan of a stored version, and its `warn` assessment has two possible origins. The scan may have raised a real warning, or it may have failed and then been allowed in claude.ai by an organization owner or a member whose custom role can manage **Libraries**. No field in the response tells the two apart, so the bot should say "warning, or a failed scan that was allowed."

Watching for changes does not reveal every approval either. If someone allows a version whose scan already reads `warn`, its `content_scan` stays exactly as it was.